**Analyzing company documents without uploading them to Claude**

Manually uploading files is unnecessary when the documents a user wants Claude to examine are stored in Microsoft SharePoint or OneDrive. Claude can search across the sites and libraries there and analyze what it finds, whether that is a project specification or a strategic plan. Anthropic introduced this ability on October 16, 2025, as part of the Microsoft 365 connector for Claude.